**Q: A rival drug is already on the market for a different disease but only in Phase II for ours. Am I right that asset-comps would list it as Phase II?**

Yes. In the enumeration phase of the asset-comps skill (Anthropic's anthropics/life-sciences repository), a competitor's development stage is recorded for the indication of the subject asset, the drug being analyzed, and for the region it applies to, along with where that stage information came from. A higher stage in another indication or region is recorded separately, so a drug marketed elsewhere but in Phase II here reads as Phase II.

Stage is one of several details captured for every competitor. The others are the drug name (generic and brand if applicable), the company or sponsor, the target and mechanism class, and a category.